Hard-coded in a freight-quoting service's internal lint rule is a list of Claude features that developers may use under the company's no-storage agreement. It was copied from a slide last year, and a teammate now argues that one blocked product should be allowed.

An old slide cannot settle the argument. For the most up-to-date information on which products and features are eligible for zero data retention (ZDR), Anthropic points customers to two places: their contract terms and their Anthropic account representative. Some published entries are worded for the present only; Claude for Excel, for example, is listed as not currently ZDR-eligible. The developer should read what the contract says about the disputed product, ask the account representative if it remains unclear, and update the lint rule from that answer.